Each claim in the JSON Web Token that Claude Tag signs for an `oauth2_jwt_bearer` credential traces back to a field in `auth` (Claude Tag API, beta, Claude Enterprise only). The `iss` and `aud` claims come from the mandatory `issuer` and `audience`; `sub` and `scope` come from the optional `subject` and `scope`. Validity is 300 seconds unless the integer `jwt_lifetime_seconds` says otherwise. Signing uses an unencrypted PEM-format RSA key, sent as the required secret `private_key`. The exchange happens at an HTTPS URL free of any IP address, username, query or fragment, given in the required `token_endpoint`.